**Closing my personal Claude account next week. I figure the export has my artifacts covered. Anything I'm missing?**

Your artifacts need saving by hand first. A Claude data export lists artifacts as links, and you can't open those links after you delete or close your account. Before then, open each artifact you want to keep and export or download it, if that's available; the copy may not include the artifact's saved data.

The export Anthropic emails when a personal account closes doesn't fill the gap. It contains no copies of your artifacts, and even if it lists them as links, you shouldn't rely on those links to open.